To coach a team of financial advisors toward the standard of its top performers, a firm can draw on evidence of how clients are actually served. A view spanning every office and advisor, covering the topics that come up, clients' feelings, and the places where service is thin, is offered for that purpose. Zocks, an AI assistant for advisors on the Claude Marketplace, provides this view under the name conversation intelligence.